Approval of an earlier quote does not carry over to its revision. Because a revised quote reaches the customer just as the first one did, it follows the same path: a draft is prepared, the diff is displayed with it, and the estimator releases it. This requirement appears under the heading "Every revision goes through the gate" in `revisions.md`, a reference file for the Claude for Manufacturing plugin's `quote-build` skill.